Each phase of a Modernization Brief runs under one of three build commands in the code-modernization plugin: `uplift` bumps the version within the same stack, `transform` rewrites modules in another technology, and `reimagine` rebuilds greenfield on a new architecture. Which one applies follows from the goal the person stated, and the `modernize-brief` command may not replace that goal with a guess of its own. Only when no stated goal is on file does the pattern found in the assessment settle the choice. The file that carries the goal is `INTENT.md`, created by `/code-modernization:modernize`.